**My understanding is that the CoinGecko connector compares up to four coins at once in Claude. Correct? And on which metrics?**

That is correct. The CoinGecko connector for Claude compares 2–4 coins side by side, so a comparison involves at least two coins and at most four. Its marketplace listing names four measures for the comparison: price, market cap (market capitalization), FDV (fully diluted valuation) and performance. A request to set three coins next to each other on market cap and FDV fits inside that range, while a five-coin lineup exceeds the 2–4 coins that the listing describes.